Claude Enterprise project tags, a beta way to label claude.ai projects with your organization's codes, suit four situations:

* Claude spend has to be charged back to a cost center, a client-matter number or some other code.
* You want a single total covering a group of projects.
* Your codes live in another system, and claude.ai should match that system.
* The number of projects is too large for tagging by hand in claude.ai.

The Admin API lets your own systems set the tags.